When a Claude Managed Agents deployment shows the status `paused`, Terraform can also report the cause. The explanation exists in that case only: every paused deployment has one, and a deployment with any other status has null in its place. The public beta Anthropic Terraform provider exposes it on the `anthropic_beta_deployment` data source as the read-only attribute `paused_reason`.

```hcl
output "pause_details" {
  value = {
    status = data.anthropic_beta_deployment.example.status
    reason = data.anthropic_beta_deployment.example.paused_reason
  }
}
```